`chat-file-upload-progress` and `chat-file-download-progress` report chat file transfers in the Zoom Video SDK for Web, as documented by the partner-built Zoom plugin for Claude. Both payloads have `fileName`, `fileSize`, `progress` and `status`. The upload event adds `receiverId` and an optional `retryToken`, and its `status` is a `ChatFileUploadStatus`. The download event adds `fileUrl`, `senderId` and an optional `fileBlob` (a `Blob`), and its `status` is a `ChatFileDownloadStatus`.

```typescript
client.on('chat-file-upload-progress', (payload: {
  fileName: string;
  fileSize: number;
  progress: number;
  status: ChatFileUploadStatus;
  receiverId: number;
  retryToken?: string;
}) => {});

client.on('chat-file-download-progress', (payload: {
  fileName: string;
  fileSize: number;
  progress: number;
  status: ChatFileDownloadStatus;
  fileUrl: string;
  fileBlob?: Blob;
  senderId: number;
}) => {});
```